Read-only mounts and one restart policy are consistent throughout the local deployment in the Claude Platform MCP tunnels quickstart (research preview). Each volume carries the `:ro` suffix, as in `./data:/data:ro`, and `restart: unless-stopped` is set on every service. Images are referenced in two ways. A sha256 digest pins `us-docker.pkg.dev/anthropic-public-registry/images/mcp-proxy` and `cloudflare/cloudflared`, whereas the sample server runs on `python:3.13-slim`. The file that declares all of this is `docker-compose.yaml`.